Marcus, a release manager, asks a remote coding session to push a version tag and remove some stale branches, and both attempts fail. He also wonders whether his protected main branch is safe from the session, given that his own account can skip the rules.

In Anthropic-hosted Claude Code cloud sessions, the GitHub proxy rejects branch deletions and any push that isn't a branch, tags included, so those failures are expected. Which branches a session may update is decided by GitHub, which applies the repository's branch protection rules and rulesets to the GitHub access that was connected. That has a catch for Marcus: a rule the connected access can bypass does not block the session's push. If he connected access that bypasses protection on main, the rule won't stop the session.